An editor at a small newsroom approved three lookups by the fact-checking agent, yet the end-of-day report says six. The report merges events from the main feed and from each agent's own feed, dropping duplicates by event ID.

The ID is the wrong key. In a Claude Managed Agents multiagent session (beta, header `managed-agents-2026-04-01`), a `user.tool_confirmation` or `user.custom_tool_result` response can appear both on the primary thread (the session-level stream) and on the subagent's own thread, and the two copies have different `id` values.

To match them, compare `type` together with `tool_use_id`, or with `custom_tool_use_id` for a custom tool result. In Python:

```python
if event.type == "user.tool_confirmation":
    key = (event.type, event.tool_use_id)
elif event.type == "user.custom_tool_result":
    key = (event.type, event.custom_tool_use_id)
```

Counting distinct keys gives the editor's three approvals.